**Q: My API provider doesn't support server-side fallbacks, so I assume I have to write all the fallback handling for my PHP app myself?**

No, the Anthropic PHP SDK covers that case. Version 0.35.0 (2026-07-01) added a client-side fallbacks middleware intended for API providers that do not support server-side fallbacks.

The server-side variant came first: version 0.28.0 (2026-06-09) added support for server-side fallbacks on refusal, in the same release that added `claude-mythos-5` and `claude-fable-5`. Both approaches were extended in version 0.40.0 (2026-07-24), which added a default option for server-side fallbacks and expanded the client-side fallback credit token types. With a provider like yours, the client-side middleware in 0.35.0 or later is the one that applies.